The PIN error category in the zoom-cobrowse-sdk skill covers four Zoom Cobrowse SDK errors. SESSION_JOIN_PIN_NOT_FOUND is 1006, SESSION_PIN_INVALID_FORMAT is 1008, SESSION_START_PIN_REQUIRED is 1009 and SESSION_START_PIN_CONFLICT is 1010. Although every name begins with SESSION, the skill lists these apart from its session errors. The skill belongs to the partner-built Zoom plugin in the anthropics/knowledge-work-plugins GitHub repository.